`claude.exe.old.` followed by a numeric timestamp is the name of the backup that a failed Claude Code update can leave on Windows. It sits in `%USERPROFILE%\.local\bin`. When an update fails to move the new version into place and then also fails to restore the old one, that directory holds the backup and no `claude.exe`. Before v2.1.281, Claude Code could delete the backup while `claude.exe` was still missing.